**My script treats any non-error response from the plugin marketplace repo validator as success. A private or misspelled repo would come back as an HTTP error anyway, right?**

No, and that assumption will let bad repositories through. Validate Plugin Marketplace Repository (`POST /v1/organizations/plugin_marketplaces/validate_repository`, part of the Plugins API for Claude Enterprise organizations) does not refuse a GitHub repository that is missing or private. It also does not refuse one that lacks the branch or commit you asked for. In each of those cases the endpoint reports the problem, and you get back a validation report with `valid: false`. Have your script parse the response body and check the `valid` field instead of relying on the absence of an error.